`incident-investigator` is included in the Rootly plugin for Claude, where it serves as a deep production-incident investigator. Its work is root-cause analysis, evidence gathering and remediation planning, and the plugin's marketplace listing places that work beyond the initial response brief. The Rootly plugin provides full-lifecycle incident management from the IDE.